In October 2024, an engineer at a logistics firm had pipelines running on three different Claude models. He heard that a cheaper way to submit large groups of requests had just appeared, and he wanted to know which models it covered and how finished it was.

That feature was Anthropic's Message Batches API, which processes large volumes of queries asynchronously at lower cost. At its launch on October 8, 2024, it was available in public beta on the Anthropic API. Three models were supported: Claude 3.5 Sonnet, Claude 3 Opus and Claude 3 Haiku. Any of his pipelines calling one of those models through the Anthropic API could use batches from that day, with the understanding that the feature was in public beta at the time.